An open-source maintainer reads her latest plugin test report and finds that one case did better without the plugin than with it. The CI job was green anyway, and she wonders whether the gate is broken.

It is working as designed. `claude plugin eval` in Claude Code (v2.1.269 or later) can run cases both with and without the plugin and report the delta, the with-plugin score minus the without-plugin score. That delta never changes the command's exit code. Scores affect the exit code through `--threshold`, which looks at each case's with-plugin score.

Problems writing or publishing the HTML report don't change the exit code either, so a passing job doesn't prove the report was produced. To catch a negative delta she reads the results: `report.html` gives such a case a red left edge.